"The capability curve" was a session at Code w/ Claude 2026 San Francisco, Anthropic's developer conference. Alex Albert of Anthropic was the speaker. It took place in San Francisco, USA, on May 6, 2026, starting at 05:35PM and ending at 06:05PM, which made it a 30-minute slot.